A CA revocation request for a Claude Enterprise MCP tunnel is addressed to an Owner, a term that includes both an Owner and the Primary Owner. Send it only after you hold the certificate authority (CA) fingerprint of every install. One install's fingerprint identifies the CA of that install alone, and any install still using the revoked CA fails requests immediately.